**Anthropic just enabled Access Transparency for us. I've been hunting for its API key and URL and can't find either. What did I miss?**

Nothing is missing, because Access Transparency has no endpoint or credential of its own. Its `anthropic_access` activities, which record human views of your covered content by Anthropic employees, show up in the Compliance API Activity Feed that you already have. You read them with your existing Compliance Access Key, and any audit, export or SIEM integration built on the Compliance API continues to apply. One setup case needs action: if the Compliance API is off for your organization, turn it on and create a key, since that is how you receive the events.